**Two event types for built-in tool results**

Code that reads built-in tool results from a session needs to check for two event types, because such a result may arrive as `user.tool_result` or as `agent.tool_result`. This applies whether the client lists events or streams them. In Anthropic's beta API, listing is done by List Events at `GET /anthropic/v1/sessions/{session_id}/events`, and streaming is done by Stream Events at `GET /anthropic/v1/sessions/{session_id}/events/stream`.